**Q: Our developers run Code sessions inside WSL. Does Claude Desktop verify that our org policy is in effect there, or only on the Windows side?**

Code sessions in WSL have their own policy status check, separate from the one for sessions on the device itself. Claude Desktop sends your organization's managed policy values to Claude Code, then asks Claude Code whether it applies those values in the WSL session. The check exists because Claude Code managed settings can replace your Claude Desktop policy.

The WSL check requires Claude Desktop 18.19841.0 or later. That is a higher minimum than the 5.1231.0 needed for the on-device check, so a version that checks local sessions may still be too old to check WSL sessions.